**When our log moves to a newer leaf format, does Anthropic migrate the history? I was planning to delete my `0x01` code path afterwards.**

Keep that code. In the Access Transparency transparency log (beta), a leaf never changes after it is written and is never re-hashed, so it holds its original version for good. A single organization's log can therefore mix leaves of more than one version, and older `0x01` leaves stay `0x01`.

Only new leaves are affected by a switch. Once the log starts writing a version, every new leaf uses it until the next version begins. That includes events with none of the version's optional fields: after the move to `0x02`, an event without `user_profile_id` is still written as `0x02`.